Members, invites and keys in a Claude Platform organization can be handled from SDK code or from the CLI. Before writing that automation, check how authentication works, which the guide at `https://platform.claude.com/docs/en/manage-claude/admin-api.md` describes. The interface behind all of these organization management tasks, whichever of the two tools you pick, is the Admin API.